A museum's exhibit-guide chatbot on Claude Fable 5.1 sometimes loses its earlier reasoning, and the developer has been comparing request logs by eye. The likely culprit is preserved thinking's prefix check: each `thinking` block's signature records the conversation before it, and the Claude API checks on replay that this history is unchanged.

Three signals locate the edit:

1. The `pattern` word and its `kind`, a vocabulary shared by the API's diagnosis header and the diff script `prefix_diff.py`.
2. The attribution line that `prefix_diff.py` prints, such as `system[i] changed at char N`.
3. The scan lead from the script's `--scan` option, a heuristic pointer to suspicious code.

The repair is to append new content and leave sent content alone, wherever such a form exists. Client-side truncation and compaction are the exception: without the `compact-2026-09-04` beta, they have no append-only form that keeps the thinking.